**`claude_user_seat_tier_updated` (Claude Compliance API)**

`claude_user_seat_tier_updated` is an activity in the Compliance API feed served by `GET /v1/compliance/activities`. It records that an organization member's seat tier was changed. The affected member is identified in two ways: `user_id` is the tagged ID of the member whose seat tier changed, and `user_email` is that member's email address at the time of the change. Both fields are strings. The response schema calls the object `ClaudeUserSeatTierUpdated`, and it also carries an `actor` field.